**Connector Requests in Claude Enterprise**

Members of a Claude Enterprise organization can ask for a connector in claude.ai's connector directory. The Claude API gathers those asks into an object called a Connector Request, which holds every request that the organization's members have made for one directory connector. If five colleagues ask for the same connector, the organization has one Connector Request for it. Each directory connector that a current member has asked for has exactly one.

The object carries no ID of its own. Its identity comes from the connector it concerns, the value of `directory_connector.id`.

A Connector Request has one of three statuses. It is `pending` as long as any member is waiting for a decision. Otherwise `status` reports the most recent decision, `approved` or `denied`, whether it was made through the Connectors API or by an owner in claude.ai. A decision does not close the object for good: when a member asks again afterwards, the same Connector Request goes back to `pending`.

Membership also shapes the list. Only requests from current members count, so the requests of someone who leaves the organization stop counting. Once no requester is left, the Connector Request is no longer returned.

The endpoint that reads these objects is List Connector Requests, `GET /v1/organizations/connector_requests`. It returns the organization's Connector Requests with the most recently requested first. The endpoint belongs to the Connectors API, which is in beta and is offered only to Claude Enterprise organizations. Claude Platform (Claude Console) organizations cannot use it, and neither can organizations that have HIPAA readiness enabled.